**`autoMode.allow` and `autoMode.environment` in Claude Code**

`autoMode.allow` and `autoMode.environment` are lists that tune the classifier behind Claude Code's auto mode. Use `autoMode.allow` for an action that is routine in your setup but keeps getting stopped, and use `autoMode.environment` to describe your trusted infrastructure. Entries are written in plain English, not as patterns. Both lists have to be in `~/.claude/settings.json`, and each should retain `"$defaults"`, since leaving it out can replace the built-in rules. Running `/auto-mode-setup` drafts the `environment` part from your project and recent sessions.